Telemetry held in CloudWatch, New Relic, Splunk, Datadog or Grafana can be queried from Claude Code through the AWS Agents for DevSecOps plugin. Two agents power that plugin, and the telemetry queries across these five tools fall to AWS Ops Agent rather than to its counterpart, AWS Security Agent.